**Gluing the redirect string together by hand feels fragile. What's the clean Python way to send the browser onward after pushing a Sign in with Claude request?**

Let `urlencode` build the query from two values, your client ID and the `request_uri` that the pushed authorization request returned:

```python
from urllib.parse import urlencode

AUTH = "https://auth.claude.com"

def authorize_url(par: dict) -> str:
    query = urlencode({"client_id": CLIENT_ID, "request_uri": par["request_uri"]})
    return f"{AUTH}/oauth/authorize?{query}"

redirect_to = authorize_url(par)
```

Here `par` is the dictionary that you saved after posting to `/v1/oauth/par`, and `CLIENT_ID` is your app's client ID. Answer the user's button click with a 302 to `redirect_to`. No other parameters go in this URL, because your back end already delivered them to `auth.claude.com`. Sign in with Claude is in beta, and no SDK covers that host.